# The `sip_connected_audio:` scope prefix

`sip_connected_audio:` is the prefix of every granular OAuth scope in the SIP Connected Audio table of `granular-scopes.md`, the reference inside the partner-built Zoom plugin for Claude (anthropics/knowledge-work-plugins). Five resources follow it: `callout_countries`, `internal_numbers`, `settings`, `trunks` and `numbers`. No scope in this table is listed without a suffix. Some endpoints show both `:admin` and `:master` forms, while others show `:master` alone.

```
sip_connected_audio:read:trunks:admin
sip_connected_audio:read:trunks:master
sip_connected_audio:write:numbers:master
```